Stronger reasoning, bigger context windows and safer outputs are the qualities that the Base44 team named in future Anthropic models, saying it will fold such models into its platform as they are delivered. Further development of autonomous app behaviors is also planned, tied to advances in Claude's reasoning. Agentic capabilities were already part of Base44, the natural language app builder, when Anthropic's case study described these plans.